"It's on the supported list, so it works with our model." A developer at a karaoke app company writes that in a design review for a lyric-quiz feature. A second capability in the design appears on no list at all, and he marks it unavailable.

Both conclusions skip a step. On Claude Models on Google Cloud (Anthropic managed), whether a feature exists and which models support it are separate questions.

For the listed feature, he should open that feature's page and read its **Availability** section, which shows the models that support it.

For the missing capability, he should first check the offering's "Features not supported" list. If the capability is listed as neither supported nor unsupported, its status is unknown, and the company's Anthropic account representative is the person to ask whether it's available.